Aisha runs IT for a regional newspaper on an eligible Claude Team plan. She has heard that reporters can be connected to a newsroom tool at login, and she needs the actual clicks and to know who else must be involved.

The feature is Claude's plugin auto-connect, in beta as of November 3, 2026 for eligible Team and Enterprise plans, and it works with connectors whose provider supports it. Setup has two halves.

1. In Claude, Aisha opens the connector in Organization settings > Connectors.
2. She chooses Set up next to Managed authorization.
3. She picks Claude-issued.
4. Someone who runs the connected app adds her organization's issuer URL as a trusted issuer.

The last step happens on the app's side. It is needed because automatic connection depends on the plugin's MCP server accepting Claude as a trusted issuer.